**Q: My role has the predict permission and my credentials are fine, yet `claude-opus-5-6` gives me a 403 on Claude Models on Google Cloud (Google managed). What am I missing?**

Check the project's data settings. Claude Opus 5.6 has a prerequisite in addition to credentials and the `aiplatform.endpoints.predict` permission. On Claude Models on Google Cloud (Google managed), the Google Cloud project must meet one of two conditions:

- Data sharing is turned on for the project.
- Zero data retention is approved for Claude Opus 5.6.

Either one is sufficient. When the project has neither, requests to Claude Opus 5.6 come back with a 403 error. A zero data retention approval has to cover that model in particular.